**Using scvi-tools methods without reading extensive documentation**

A scientist with scRNA, epigenetic or spatial single-cell data may want the deep learning methods of scvi-tools but not the long reading that extensive documentation requires. Claude has a skill designed for that person, offering step-by-step workflows, parameter tuning guidance and troubleshooting for the models it covers. The skill to add is the scVI-Tools skill bundle.